Without write access to the modelcontextprotocol/modelcontextprotocol repository, a person cannot open a discussion in it, and the route for a new idea, feature request or question about the Model Context Protocol (MCP) is the project's Discord. Meeting agendas, meeting notes and announcements have their own home. They are posted in that repository's GitHub Discussions, with agendas and notes filed under the Meeting Notes categories.